**Where Anthropic keeps its agent-building recipes**

A developer who wants worked examples of agent building, starting with SDK basics and continuing to the coordination of several agents and deployment in production, can find them in Anthropic's claude-cookbooks GitHub repository. All of these examples use the Claude Agent SDK. They sit together in one directory, `claude_agent_sdk`, whose README carries the heading "Building Powerful Agents with the Claude Agent SDK".